**The `Retain` reclaim policy and uninstalling**

`Retain`, when it's the reclaim policy of your storage class, keeps the disks behind deleted volumes in place. An uninstall of self-hosted Claude Managed Agents on Kubernetes deletes the sessions' volumes, but under this policy their disks stay until you delete them yourself. A second item lies outside the uninstall commands too: if a tool such as Argo CD manages the deployment, its automated sync must be turned off permanently.